**Checklist for a heavy Excel session with Claude for M365**

*Before starting*

1. **Estimate the workbook's size.** Visit every sheet and press Ctrl+End to jump to its last cell. Multiply the row number by the column number, and sum the products over all sheets. A sheet ending at Z100000 has 26 columns and 100,000 rows, roughly 2.6 million cells. The last cell shifts when empty cells carry formatting, so the count for a sheet can exceed its actual data.
2. **Check whether the browser can take the file.** Depending on your subscription, a browser opens workbooks of up to 100 MB. Larger files belong in Excel on the desktop.
3. **Expect the web request cap.** In Excel on the web, a single request is limited to 5 MB, which means that Claude's large reads and writes can fail there.
4. **Check the Office build.** Use 64-bit Office for large workbooks. The 32-bit version of Excel is limited to up to 4 GB of memory on 64-bit Windows.
5. **Deal with any running data refresh.** Wait for it to end, or stop it by pressing Esc or selecting Stop Refresh.

*While Claude works*

6. **Let each step finish.** Claude sends a step to Office and waits for the result. Do not click, type, or edit in the meantime.
7. **Hold back other heavy actions.** Do not run macros or begin a data refresh.
8. **Answer the add-in prompt correctly.** If Office asks whether to keep running the add-in, continue.